**Letting an MCP widget see what Claude asked for**

To highlight a search term, an MCP app widget has to know the request that produced its data, meaning the arguments Claude supplied when calling the tool. The host delivers those arguments to the widget through a dedicated handler. In the messaging reference of Anthropic's `build-mcp-app` skill, the `@modelcontextprotocol/ext-apps` handler that receives them, as an object with an `arguments` field, is `app.ontoolinput`.

```js
app.ontoolinput = ({ arguments }) => {...}
```